**What's Block's plan for the know-how its staff build up using AI?**

Bradley Axen, Block's Head of AI Capabilities, described the goal to Anthropic in October 2026: document everything Block is learning from the people doing the work, then put it into a system that everyone benefits from. The intended result, in his words, is that "every time you run an agent, you know it has the best context available to contribute to your work." Axen framed this as a goal, tied to his view that context and organizational knowledge should be remembered at a system level rather than by individuals.